**Q: I'm new to MCP and want to wrap a code upgrade job that can run for hours. How did teams handle that before tasks, and what went wrong?**

Amazon's code migration tools were a motivating case in SEP-1686, the Model Context Protocol Tasks proposal created 2025-10-20. Those tools analyze dependencies, transform code and validate changes across repositories, in jobs lasting minutes to hours.

Developers wrapping them in MCP servers split each job into a `create` tool and a `get` tool. That forced models to manage state and poll repeatedly for completion, and developers had to replicate the mechanism across many tools. The proposal introduced tasks (pollable requests with deferred results) in response. It is preserved as a historical record of the experimental feature in the `2025-11-25` specification.